Printing the token size of `CLAUDE.md` for `claude-opus-5-6` needs an import, a client, one request and a print statement in Python:

```python
from anthropic import Anthropic

client = Anthropic()
resp = client.messages.count_tokens(
    model="claude-opus-5-6",
    messages=[{"role": "user", "content": open("CLAUDE.md").read()}],
)
print(resp.input_tokens)
```

The file's text becomes the `content` of a user message, and the printed value is the response's `input_tokens`. Keep `model` equal to the ID used for inference, as the count depends on the model. The Anthropic Python SDK method behind this is `client.messages.count_tokens`.